Two addresses matter when looking up Zoom's clinical notes endpoints: where the official definition is published and where requests go. The definition is the OpenAPI JSON at https://developers.zoom.us/api-hub/healthcare/methods/endpoints.json, and the base URL for calls is `https://api.zoom.us/v2`. Both addresses are given for the Zoom Healthcare API in `skills/rest-api/references/healthcare.md`, part of the partner-built Zoom plugin for Claude in Anthropic's knowledge-work-plugins repository, which treats that JSON document as canonical.